A product manager for a language-learning app has an average session length and suspects that it hides both casual visitors and very heavy users. The statistical-analysis skill in Anthropic's Data Analyst plugin recommends reporting key percentiles, which tell a richer story than the mean alone:

```
p1:   Bottom 1% (floor / minimum typical value)
p5:   Low end of normal range
p25:  First quartile
p50:  Median (typical user)
p75:  Third quartile
p90:  Top 10% / power users
p95:  High end of normal range
p99:  Top 1% / extreme users
```

She reads p50 for the typical learner, p90 for power users and p99 for the extremes, while p5 and p95 mark the ends of the normal range. The skill's example narrative shows the result: "The median session duration is 4.2 minutes, but the top 10% of users spend over 22 minutes per session, pulling the mean up to 7.8 minutes."